Diego created a tunnel a few minutes ago for a demo and wants to confirm that it exists. His first idea is to download every tunnel, parse the timestamps and sort them in his own code to find the latest one.

That sorting step is unnecessary. The List Tunnels endpoint of the Claude API, `GET /v1/tunnels`, already orders results by creation time with the newest first, meaning `created_at` descending. The first entry of the `data` array on the first page is therefore the most recently created tunnel among those returned.

```bash
curl "https://api.anthropic.com/v1/tunnels?limit=1" \
    -H 'anthropic-version: 2026-10-21' \
    -H 'anthropic-beta: mcp-tunnels-2026-06-22' \
    -H "Authorization: Bearer $ANTHROPIC_API_KEY"
```

Here `limit=1` asks for one tunnel per page. Archived tunnels are left out by default. The Tunnels API is in research preview, requires the `anthropic-beta` header shown, and may change without a deprecation period.